**Can I point the gateway URL at a proxy on the user's own machine?**

*We run a local tunnel to Bedrock on our laptops. Will the Enterprise Admin Console for Claude Desktop 3P accept a loopback address, or only public HTTPS?*

It accepts loopback. On the **Connection** page, **Gateway base URL**, **Bedrock base URL**, and **Vertex AI base URL** normally take an `https://` URL, but `localhost`, `127.0.0.1`, and `[::1]` also work, over either `https://` or `http://`. Every device needs Claude Desktop 1.52386.0 or later for that.

Before you save, confirm that the proxy or tunnel to your provider really runs on every device. Claude Desktop delivers model requests to whichever program responds at that address, so a localhost value is appropriate only when your tunnel is in place fleet-wide.